**Can I quote the noise floor for the rep count I plan to use later?**

*My Claude app's baseline eval ran with 2 reps per case. I might go to 5 eventually. Which setup does the noise floor describe?*

It describes the setup that actually ran, so 2 reps. The noise floor is the half-width of the paired-difference confidence interval on your target metric, the number you're trying to move. It is taken at the current n × R, where n is the number of cases and R is the reps per case, and it comes from the baseline at its real rep count. A figure for a rep count you haven't run doesn't describe the eval you have. Before hill-climbing, set this number next to the headroom (ceiling minus baseline) and the smallest improvement you would act on.